## `generate_tool_call_response()` needs a condition in front of it

`runner.generate_tool_call_response()` belongs to the beta tool runner in the Claude API's Python SDK, and calling it executes the tools for the current turn. Because real work happens, such as a file being written, the call is gated on the turn's `stop_reason`. It is allowed after `tool_use` or `pause_turn` and never after any other value.

```python
message = stream.get_final_message()
if message.stop_reason in ("tool_use", "pause_turn"):
    tool_turn = runner.generate_tool_call_response()
```